Priya maintains a claims-routing service at an insurance broker, and her company buys its cloud services through Amazon. She wants the service to call Claude through Amazon Bedrock, but its Anthropic Python SDK (anthropic-sdk-python) is pinned at version 0.13.0, and she can find nothing for Bedrock in the installed package.

Her pin is one release too old. Version 0.14.0 of the Anthropic Python SDK, released on 2024-01-31, included the Bedrock SDK in the package, so 0.14.0 is the first version that gives her Bedrock support from the same install. She should check which API she needs before choosing a new pin, because the Messages API for Bedrock arrived separately in version 0.18.0 on 2024-03-04. If her service sends Messages requests through Bedrock, she needs to move to at least 0.18.0.